**Pausing a script until a colleague signs in**

Fatima automates acceptance tests for an MCP server, but only the account owner, her manager, can complete the login. Her script currently sleeps for a fixed time and hopes he has finished.

The MCP Inspector CLI offers `--wait-for-auth <sec>`, made for use after a login is handed off to a human:

```bash
mcp-inspector --cli --transport http --server-url https://api.example/mcp \
  --wait-for-auth 120 --method tools/list
```

The CLI polls the Inspector's OAuth state file until a token for `--server-url` appears, then injects that token and makes the call. The number is the limit in seconds. If nothing arrives within 120 seconds here, the command exits with code `3` (`auth_wait_timeout`). Code `3` is also used for `no_stored_token` under `--use-stored-auth`, so the name identifies which failure occurred.